**Serving one claimed work item from a fresh process in TypeScript**

When an `ant beta:worker poll --on-work` script gives a claimed work item to a new process, that process has to serve just that one managed-agents session, with no polling of its own. In the Anthropic TypeScript SDK the identifiers can come from the environment: `ANTHROPIC_WORK_ID`, `ANTHROPIC_ENVIRONMENT_ID`, `ANTHROPIC_SESSION_ID` and `ANTHROPIC_ENVIRONMENT_KEY` are read when no arguments are passed. The call that does this is `handleItem()` on the beta self-hosted worker.

```ts
const worker = client.beta.environments.work.worker({ workdir: '/workspace', tools });
await worker.handleItem();
```